Sailors planning a month-long coastal passage get port-by-port notes from an app that calls Claude through the Messages API on Amazon Bedrock. Long itineraries end abruptly, so the developer splits each coast into chunks by hand, and the chunks repeat one another.

Resumable Messages remove the need for manual splitting. With this beta, enabled by `resumption-2026-10-08`, the API can pause a turn that hits `max_tokens` and hand back a resumption token, and the next request continues the same text.

Amazon Bedrock offers it for ten models: Claude Fable 5.1, Claude Fable 5, Claude Mythos 5.1, Claude Mythos 5, Claude Opus 5.5, Claude Opus 5, Claude Opus 4.8, Claude Sonnet 5.5, Claude Sonnet 5 and Claude Haiku 5.5. AWS GovCloud doesn't have the feature. Amazon Bedrock (bedrock-runtime) is a separate option with a different model list.